`morning-plant-pulse`, a skill in Anthropic's Claude for Manufacturing plugin, ends each run with a status line. After a successful publish it is the dashboard line with its URL. When publishing fails or the tools are absent, the fallback applies: the page in the conversation, a placement line ("save it over yesterday's"), and "The dashboard was not updated: [reason]." The skill says the run never stalls on a failed publish.